**Quantium's outlook on agent demand? And what limits it?**

Justin Spratt, Executive, AI Partnerships at the Australian AI and data analytics firm Quantium, told Anthropic that demand for agents over the next two to three years appeared to be exponential. Someone, he said, must build and manage those agents to ensure economic value is delivered to the client, and he called that a much bigger opportunity space than the one Quantium had been operating in two years earlier. On the limit, his view was direct: "The constraint isn't demand. It's change management."